**Design note: where the MongoDB credential lives in a Claude Managed Agents integration**

**Context.** With Claude Managed Agents, driven through the Anthropic SDK's beta surface, the agent loop and its sandbox are hosted by Anthropic. Connecting MongoDB Atlas therefore leaves one component for the developer to host: the data path between the agent's requests and the cluster.

**Goal.** The MongoDB credential never enters the agent context, a cloud sandbox's environment, or a file the agent can read.

**Options.** The Claude Cookbook guide for MongoDB Atlas, published June 22, 2026, describes three ways to wire the data path. Path A is a host-side custom tool, Path B puts pymongo inside a self-hosted sandbox, and Path C is a self-hosted MongoDB MCP server. The guide recommends Path A as the lightest option and the one that keeps the credential fully host-side.

**Mechanism of Path A.**

1. The application defines a custom tool on the agent.
2. The agent calls the tool, and the session pauses with `requires_action`.
3. The application's own process runs the query, for example with pymongo.
4. The application posts a `user.custom_tool_result` event back to the session.

**Consequences.** Because step 3 happens in the application's process, the secret stays out of the sandbox and MongoDB can sit in a private VPC. The agent can run only a fixed, audited set of queries. No standing server has to be operated.

**Scope.** Anthropic recommends the host-side custom tool for any secret-bearing data source connected to a managed agent, MongoDB being one case.